A brand designer spends her afternoons checking colleagues' mockups against the company's rules by eye. She would like the design software to do that check, but she has never built an extension. Andy Reed, Senior Content Designer at Brex, had never imagined writing code or building plugins when he joined the company. Using Claude Code, Anthropic's agentic coding solution, he built a Figma plugin that automatically reviews designs against Brex's standards. Anthropic's October 2025 article on Brex presents it as one of the tools Reed discovered he could now build, although he had never imagined creating them. Reed described the experience in one line: "It feels like I have the world's best intern."